When a long Claude API agent session is running short of context window, old tool uses and thinking can be cleared on the server to free space. That space has a price: each clear rewrites the cached conversation and so undercuts prompt caching. Anthropic's measured run for the platform docs found the clearing cost more than it saved. The feature is context editing, and it is properly classed as a context-window tool rather than a way to cut spend.